A school business officer keeps a separate write-up describing how the enrollment budget workbook calculates its totals. The workbook has since been emailed around many times, and most recipients never received the write-up.

A better home for those explanations is the spreadsheet's own cell comments, and Claude can write them. Comments travel with the file wherever it goes, whereas external documents get separated from it and lost.

With file creation enabled in settings, she uploads the workbook to Claude and asks: "Add comments explaining any complex formulas directly in the file." The explanation then sits on the cell that it describes. In Claude Academy's inherited-spreadsheet example, readers see such comments by hovering over cells with red corners.